**Q: My understanding is that Anthropic has no embedding model of its own and points people to another company. Is that correct?**

That matches what the embeddings guide in Anthropic's Claude Cookbooks repository states. According to the guide, Anthropic does not offer its own embedding model and has partnered with Voyage AI as its preferred provider for text embeddings, meaning vectors of floating point numbers that represent text strings. In practice, a developer who follows the guide signs up with Voyage AI, gets a Voyage API key, and requests embeddings from Voyage's models through the `voyageai` Python package or through HTTP requests.